**In review**, on a Linked billing app that is already live (Claude Platform OAuth, beta), means Anthropic is examining a change you made. The status doesn't hold the change back. A change takes effect as soon as the Claude Console saves it, so customers see it before the review finishes. When Anthropic reaches a result, it usually sends an email to the person who saved the change.